`tab_opened` is the state change that a successful `new_tab` result must carry in the Claude API's browser use tool (`browser_toolset_20260801`). The result's `browser_state` block, which reports open tabs, needs exactly one such entry, and its `tab_id` has to equal the identifier of the tab marked `active: true`. In this result, `tab-3` fills both roles:

```json
{
  "type": "tool_result",
  "tool_use_id": "toolu_01WvHSbQVV9j5nWGvTmk4vNL",
  "toolset_name": "browser",
  "content": [
    {
      "type": "browser_state",
      "tabs": [
        { "tab_id": "tab-1", "title": "Documentation", "url": "https://example.com/docs" },
        { "tab_id": "tab-3", "title": "", "url": "about:blank", "active": true }
      ],
      "state_changes": [{ "type": "tab_opened", "tab_id": "tab-3" }]
    }
  ]
}
```